To log each request to use a tool, a Python Agent SDK application needs three pieces of data: an identifier, a name, and the input. The SDK packages them as `id: str`, `name: str`, and `input: dict[str, Any]` in the dataclass `ToolUseBlock`. This block describes the request only; the outcome of running the tool is a different type, `ToolResultBlock`.

```python
if isinstance(block, ToolUseBlock):
    print(block.id, block.name, block.input)
```